When code has to switch between Zoom Virtual Agent campaigns programmatically, the campaign identifier can be supplied through `ZVA_CAMPAIGN_ID`. A web embed that does not use campaign mode can take the entry ID path, which is supplied through `ZVA_ENTRY_ID`. Neither value is mandatory: the environment-variables reference in the virtual-agent skill of the partner-built Zoom plugin (anthropics/knowledge-work-plugins on GitHub) describes each one as optional.